**Finding a remote session user's email address**

A client that wants a remote session user's email address or the `started_by_user` value cannot get either from the Compliance API's transcript endpoint, Retrieve remote session messages. That response does embed metadata under `session` alongside the paged `data` array of messages, yet it returns null every time for both `session.started_by_user` and `session.user.email_address`. The place to obtain them is the Compliance API's remote sessions list endpoint.